A graduate student in history wants Claude to work with her stack of PDF articles and to find related passages by meaning. She learns best by running working examples and changing them, and stitching together forum snippets has gotten her nowhere.

The Claude Cookbook suits her. According to the evaluation recorded in its retrieval augmented generation (RAG) guide, published July 2, 2024, the Cookbook provides interactive Jupyter notebooks that demonstrate functionality such as PDF handling and embeddings, the vectors used to search text.

The RAG guide is a practical place to see embeddings in use, since it builds an in-memory vector database with embeddings from Voyage AI. Its setup includes these installs:

```
%pip install anthropic
%pip install voyageai
```

She needs API keys from both Anthropic and Voyage AI to run that guide.